**Whose tools, memory and bill does Claude use in Slack?**

When Claude in Slack draws on your personal claude.ai connectors, charges your seat, shows results only to you, and operates outside channel and workspace memory, you are in a one-to-one DM with Claude Tag. When it instead reaches the tools an admin connected, adds to channel memory, and bills the organization, you are in a channel. Claude Tag splits ownership this way: a channel owns its access, while the individual user owns access in a one-to-one DM.